**Walkthrough: From a Dashboard Prototype in Claude to an Omni App**

This walkthrough follows an analyst at an organization that uses Omni Analytics, an AI analytics platform powered by Claude. Each stage reflects what Omni's Claude Marketplace listing says the product does.

**Stage 1: Connecting.** The analyst connects to Omni, which brings the data team's metrics, context and permissions directly into Claude. Omni's semantic model, where the organization's metrics and joins are defined, becomes what Claude knows about the data. The listing's stated aim is analytics workflows that are secure, governed and consistent throughout the organization.

**Stage 2: Querying.** When the analyst asks a data question, Claude draws on the metrics and joins already defined in the semantic model rather than compiling every query from scratch, which the listing describes as a gain in agent efficiency. Each query runs with the user permissions defined in the data model.

**Stage 3: Prototyping.** The analyst quickly builds a dashboard in Claude.

**Stage 4: Converting.** That prototype is turned into a live, interactive Omni app, which is governed and shareable.

**Stage 5: Managing.** Dashboards and apps imported to Omni can be centrally managed. The listing groups this central management with per-query permissions under the heading of built-in security and content management.

**Stage 6: Returning to Claude.** The finished Omni app can be brought back inline with Claude.